Mei, a freelance web developer, has finished a Claude Code plugin and realizes she never recorded which release it is. She wonders what number it carries now and how to write one properly.

The `version` field in `plugin.json`, the plugin's manifest, holds that information. According to the plugin-dev manifest reference, a plugin that does not specify a version gets the default `"0.1.0"`, which is what Mei's plugin has at the moment. To set another value, she writes a string in semantic versioning format, which is three numbers separated by dots in the order MAJOR.MINOR.PATCH:

```json
{
  "version": "2.1.0"
}
```

The value goes in quotation marks because the field's type is a string. In this example, MAJOR is 2, MINOR is 1 and PATCH is 0.